reportlab's canvas is what Anthropic's `pdf` skill (anthropics/skills repository) uses for basic PDF creation. `canvas` is imported from `reportlab.pdfgen` and `letter` from `reportlab.lib.pagesizes`. `canvas.Canvas("hello.pdf", pagesize=letter)` starts the document, `drawString` places text at an x and y position, `line` draws between two points, and `save()` writes the file. Content is positioned with expressions such as `height - 100`.

```python
from reportlab.lib.pagesizes import letter
from reportlab.pdfgen import canvas

c = canvas.Canvas("hello.pdf", pagesize=letter)
width, height = letter

c.drawString(100, height - 100, "Hello World!")
c.drawString(100, height - 120, "This is a PDF created with reportlab")
c.line(100, height - 140, 400, height - 140)
c.save()
```